A newsroom's platform developer wants to block web lookups during embargo hours. His draft splits a tool's identifier at the underscores to extract a name and a date, and it keys another rule on the label of a group of tools.

Both habits are unsafe with Inference hooks (Claude Enterprise only), where an AI security server allows or denies tool call frames, the requests listing Claude's tool calls. Each `tool_use` block has a `tool_info` object. Its `tool_type`, present on every platform tool (one the Claude API runs) and some client tools, is the versioned type of an Anthropic-defined tool. It should be matched exactly, as in this Python check:

```python
is_search = info.get("tool_type") == "web_search_20250305"
```

Here `info` is the `tool_info` object. The `toolset_name` field, on some tools only, names the server or group of tools that the tool belongs to. It isn't a stable identifier, so his rule shouldn't depend on it staying the same.